Edits to earlier messages, `tools`, or `system` can be located from logs before `prefix_mismatch_behavior` is used to enforce the prefix check on thinking blocks. When the Claude API leaves the check unenforced on a request, a thinking block that fails it still goes to the model as is. As of September 14, 2026, requests with the `thinking-binding-controls-2026-08-01` beta header had such blocks named in `input_transformations`. The entry type to log is `thinking_mismatch_allowed`.